A food bank network describes each Claude project with four labels: program, county, funder and year. One call carrying all four is rejected with `invalid_tag_value`, and the volunteer developer can't see from the response which of the four is at fault.

With project tags, a beta feature of the Admin API, errors that carry an `error_code` don't name the tag that caused them. To isolate it, the developer sends the tags one at a time and notes which request fails. This test changes real data, because each request that the API accepts takes effect. If program, county and year go through while funder is refused, the project is left with three of its four tags. The developer should then send a funder value that follows the rules for values, so that the project gets its complete set.